Arjun, a data engineer, wrote a Python MCP server that runs SQL queries. His team installs it from an in-house package index, and he wants to list it publicly without changing where it lives.

The MCP Registry, currently in preview, supports only the official PyPI registry at `https://pypi.org` for Python packages of this type, so the in-house index can't serve as the source. Once Arjun uploads the package to PyPI, he describes it in `server.json`, the file that defines his registry listing, with `registryType` set to `"pypi"` and the PyPI project name as `identifier`:

```json
{
  "registryType": "pypi",
  "identifier": "database-query-mcp",
  "version": "1.0.0",
  "transport": {
    "type": "stdio"
  }
}
```

This object goes inside the `packages` array, below the server's top-level `name`, `title`, `description` and `version`.